**Q: So I spent a whole afternoon on Anthropic's Agent SDK workshop, and now my team tells me we'll mostly be working in Claude Code. I'm guessing I have to throw all of that out and relearn from scratch?**

You don't. The mental models that you built with the Claude Agent SDK transfer directly to Claude Code, because the two share the same underlying primitives: tools, sub-agents and hooks. Your understanding of a tool as something the model chooses to call, a hook as something that fires automatically on an event, and a sub-agent as a worker for the main agent remains useful. The transfer is conceptual, though. The workshop exercises target the SDK's Python API specifically, so they can't be run with Claude Code in the SDK's place.